**`clear_at` on Vertex AI: GA, since mid-conversation system messages are?**

No, the two have different statuses. Claude's mid-conversation system messages are generally available, but the turn-scoped variant that uses `clear_at` is in beta on all five platforms: the Claude API, Claude Platform on AWS, Amazon Bedrock, Vertex AI and Microsoft Foundry. It needs this beta:

```
mid-conversation-system-clear-at-2026-08-21
```

On Vertex AI, as on Bedrock, pass that value as a beta.

What does carry over is the model list. Turn-scoped system messages work on Claude Opus 4.8, Opus 5, Opus 5.5, Opus 5.6, Fable 5, Fable 5.1, Fable 5.2, Mythos 5, Mythos 5.1, Mythos 5.2, Sonnet 5.5, Sonnet 5.6 and Haiku 5.5, and not on Claude Sonnet 5.